The page https://revalidata.com/accuracy is where a contract-reading plugin for Claude says it publishes a measurement of how often it misses dates. For the deadlines and critical dates that it does find, the plugin reports three things: the date itself, the consequence of missing it, and the contract passage behind it when a passage was captured. Both this description and the warning about missed dates come from the Claude marketplace listing of Revalidata Contracts, so its output should not be assumed to hold every date in a contract.